Claude Sonnet 5 uses one of three model IDs depending on the platform. The plain ID `claude-sonnet-5` works on the Claude API, Microsoft Foundry, Claude Platform on AWS, and Claude Models on Google Cloud in both its Google managed and Anthropic managed forms. Amazon Bedrock uses `anthropic.claude-sonnet-5`. Amazon Bedrock (bedrock-runtime) uses `global.anthropic.claude-sonnet-5`. The two Bedrock entries are the only ones that add a prefix.